Tomás maintains a tool that drafts replies for a hotel's front desk with Claude on Claude Platform. His prompt holds instructions and sample guest exchanges in one long block, separated by rows of dashes he typed by hand. Even he has trouble seeing where the rules stop and the samples begin.

Tags solve this. They are labels in angle brackets, and they help Claude tell the examples in a prompt apart from the instructions. A pair of `<example>` tags goes around each example, and a pair of `<examples>` tags goes around the whole set:

```text
<examples>
<example>
Guest: Is late checkout possible?

Yes, until 1 p.m. Enjoy the slow morning.
</example>
<example>
Guest: The shower is cold.

Sorry about that. Someone is on the way up.
</example>
</examples>
```

Tomás deletes the dashes and leaves his instructions outside the tags.